Wireframes, which show a design's structure without its finished visuals, are what Nate Parrott recommends requesting first from Claude Design when fidelity doesn't matter. The Anthropic product designer wrote on July 24, 2026 that asking for wireframes is much faster and keeps Claude focused on the higher-level structure of a design instead of the visuals. He calls it a great way to try many different ideas quickly.